**Q: Code review question: a teammate deleted our effort setting from the Claude API request, saying the default is fine. Should I approve?**

Ask for it back. Default effort differs between Claude models, so a request with no effort value can run at a different level once the model changes. Since effort controls how many tokens the model spends, an unnoticed shift affects both speed and capability. An explicit value keeps the level under your control.

When choosing that value, check it against the `thinking` setting in the same request. The levels a model accepts depend on the `thinking` setting the code sends, so limit any testing to levels that your model accepts with that setting, looking both above and below the default.